How many active users does a published connector have, how many tool calls has it received in total, and how has its rank in the Claude connector directory changed over time? Those three questions are answered under Adoption, one part of the dashboard that Anthropic provides to publishers of directory connectors. This connector dashboard, which tracks performance across Claude products, was announced in public beta in the Claude changelog entry of June 8, 2026.